A consultant juggles several client projects, each in its own folder. She starts Claude Code in one of them, goes looking for yesterday's conversation about a billing script, and finds that it isn't in the list. She worries that it was deleted.

The likelier explanation is that she had that conversation in a different folder. Every Claude Code conversation is a session tied to the directory it runs in. The session picker, opened with this command, shows only part of her history at first:

```
/resume
```

By default, it lists sessions from the current worktree. A git worktree is a separate directory created for an individual branch. The picker has keyboard shortcuts that widen the list to other worktrees or to other projects, and widening it to other projects is how she can look for the billing conversation.